**Public links for shared Claude chats**

A public link is a web address that opens a shared Claude chat for anyone who holds it. Visitors do not need a Claude account. They get a view-only page, so they can read the exchange but cannot continue the conversation from it.

What the link shows is a snapshot, meaning the chat as it stood at the moment of sharing. Suppose a user shares a conversation after ten messages and then sends five more. People opening the link still see the first ten. The later five remain private unless the user updates the snapshot.

Availability depends on the plan. Free, Pro, Max, and Ultra users can create public links. Members of Team and Enterprise plans cannot: a chat they share can be seen only by members of the same organization who are signed in.

Because the page opens without an account, people often ask whether it will appear on Google. Anthropic asks search engines not to list it. Each shared chat page includes a "noindex" instruction, the standard signal that tells Google and other search engines to keep a page out of their results. Major search engines honor that instruction, but Anthropic cannot guarantee that every crawler on the internet does.